**Doesn't staying on one Claude API version mean that nothing gets added until I upgrade? That's how I've always understood pinning.**

A pinned version protects what already exists, and additions can still arrive. For any given Claude API version (the date in the `anthropic-version` header), Anthropic preserves existing input parameters and existing output parameters. Without changing the version, Anthropic may still:

- add more optional inputs
- add more values to the output
- change the conditions for specific error types
- add new variants to enum-like output values, meaning outputs drawn from a set of named options, such as streaming event types

So the parameters that your code sends and reads today stay in place on that version, while the responses and errors around them can grow or shift in those four ways.